**Subagents in the Claude Agent SDK**

Subagents are agents to which a main Claude Agent SDK agent can hand off isolated pieces of work. Offloading work this way keeps the main agent's context lean, which makes subagents a recommended tool for long or expensive tasks. An application can follow them with the `SubagentStart` and `SubagentStop` hooks, callbacks that fire when a subagent spawns or completes and are available in both the Python and TypeScript SDKs.